**Why an 8D keeps the plant's or customer's template**

A quality manager's 8D goes to a customer against a contractual format, so restyling it would make it wrong. For that kind of reason, Claude for Manufacturing skills produce an 8D, an NCR, a quote or a supplier RFQ package in the template that the plant or the customer already uses. The plugin's style guide calls these outputs controlled documents and keeps its house artifact look off them.